Letting a user choose a destination in Zoom Team Chat starts with showing that user the channels they can see. An integration may also create channels, provided the API and account policy allow it. These two tasks, listing visible channels and conditional channel creation, are the typical channel-management use cases for the Zoom Team Chat API given in `partner-built/zoom-plugin/skills/team-chat/examples/channel-management.md`, a file from the Zoom plugin's team-chat skill in the anthropics/knowledge-work-plugins repository on GitHub.